# Engineers and learners: two Unreal scenarios from the Zoom plugin compared

The partner-built Zoom plugin for Claude, published in Anthropic's `knowledge-work-plugins` repository on GitHub, includes a skill for using the Zoom Meeting SDK from Unreal. That skill outlines three high-level scenarios. The first is a virtual event experience. The other two, industrial remote collaboration and training/education simulation, both involve simulation and both rely on Blueprint, the Unreal layer to which the skill assigns interface work.

| Aspect | Industrial remote collaboration | Training/education simulation |
|---|---|---|
| Who joins | Engineers | Learners |
| How they join | From an Unreal simulation app | Via an Unreal experience |
| Role of Blueprint | Drives low-code UI interactions | Simplifies session controls and overlays |
| Additional element | Shared scene context accompanies the live meeting discussion | A fallback path exists for wrapper/API differences across versions |

The two descriptions of Blueprint stress different things. For the engineers' app, the skill characterizes the UI interactions as low-code and says that the Blueprint layer drives them. For learners, it names specific interface elements, the session controls and the overlays, and says that they are simplified in Blueprint.

Each scenario also has one element that the other lacks. Only the industrial scenario pairs the live discussion with shared scene context. The training scenario is the only one of all three that mentions versions: because the wrapper or the API can differ from one version to another, its design includes a fallback path.